# Bug report: fetch log shows no URL

**Component.** A Python handler for streamed Messages API events, already parsed into dictionaries, in requests that use Claude's web fetch tool.

**Observed.** The handler logs each `server_tool_use` block (the block that marks Claude's decision to run a server tool), but the URL column is always empty.

**Root cause.** The handler looks for the URL in the start event, which holds only the block's type, id and name:

```sse
event: content_block_start
data: {"type": "content_block_start", "index": 1, "content_block": {"type": "server_tool_use", "id": "srvtoolu_xyz789", "name": "web_fetch"}}

event: content_block_delta
data: {"type": "content_block_delta", "index": 1, "delta": {"type": "input_json_delta", "partial_json": "{\"url\":\"https://example.com/article\"}"}}
```

The URL comes afterward, in a `content_block_delta` with the same `index`, as JSON text inside `partial_json`.

**Fix.** One option is to read the delta. Another is to log from the result. Fetch events share the stream with Claude's text, and the stream pauses while the fetch runs. A new `content_block_start` then delivers a `web_fetch_tool_result` block, after which Claude's response carries on. That block's `tool_use_id` equals the `id` of the `server_tool_use` block, and on success its `content` is a `web_fetch_result` with the fetched `url` and a nested `document`.

```python
def log_fetch(event):
    if event["type"] != "content_block_start":
        return
    block = event["content_block"]
    if block["type"] != "web_fetch_tool_result":
        return
    result = block["content"]
    if result["type"] == "web_fetch_result":
        source = result["content"]["source"]
        print(block["tool_use_id"], result["url"], source["media_type"])
```

**Expected output.** For a text page, the document's `source` is `{"type": "text", "media_type": "text/plain", "data": "Article content..."}`, so the handler prints `srvtoolu_xyz789 https://example.com/article text/plain`.